Two engineers on a solar-panel sizing calculator disagree in a pull request. The helper under review decides whether to offer a model the tool for running code, and it checks the first field in the model's metadata with a matching name.

The reviewer is right to object. After the October 6, 2026 update, the Models API (`GET /v1/models` and `GET /v1/models/{model_id}`) had two fields with that name, answering different questions:

| Field | What it reported |
|---|---|
| `capabilities.server_tools.code_execution` | Whether the model accepts the code execution tool |
| `capabilities.code_execution` | Whether code can call the request's other tools |

The helper should read the nested field under `server_tools` before adding the code execution tool. The top-level field matters for a different design, such as one where running code needs to call the calculator's own weather-lookup tool.